**`output_config` rejected on an assistant message type, in both our services?** One is Python, one is TypeScript, both on the beta API, and the type checkers agree with each other.

They're right. In the Anthropic Python SDK v2 and TypeScript SDK v1, `BetaMessageParam` is a union of one type per role, and `clear_at` and `output_config` exist only on `BetaSystemMessageParam`. `BetaUserMessageParam` and `BetaAssistantMessageParam` don't have either field, so remove them from those messages. The system type differs in another way: its `content` is optional. In Python, read it with `message.get("content")` or rule out the `"system"` role first. In TypeScript, the `content` of a `BetaMessageParam` can be `undefined`, and you must check `role` before reading `clear_at` or `output_config`.